**Q: My MCP tool spins up a VM and then has to ask the user what to do with it. How does SEP-2322 classify something like that?**

That is a persistent tool, and it matches one of the examples in SEP-2322 (Multi Round-Trip Requests), the Model Context Protocol proposal created on 2026-02-03. Persistent tools accumulate state on the server side. The server may generate a large amount of state before requesting more information from the client and need to pick that state up afterward to continue. It may also need to keep processing in the background while it waits, which requires server-side state to track the ongoing work. The proposal's two examples are accessing an agent and spinning up a VM that needs user interaction to manipulate it.